An analyst at a budget office opens Claude Desktop on her agency laptop, signs in, and finds the list of models blank. Her IT contact's first instinct is to reinstall the app and redeploy the device profile. That effort would be wasted. In Claude for Government, an empty model picker in Claude Desktop doesn't point to a problem with the device's configuration.

The place to look is the user's account. An organization owner, the person who manages her organization in the Claude for Government web portal, should check the analyst's seat tier and the models that come with it. Her role and seat tier appear under People, then Users, in the admin view. Once the owner has checked these, the analyst restarts Claude Desktop.